When an RBAC (role-based access control) Role was made, and when it last changed, can be read through the Anthropic Terraform provider as datetime strings in RFC 3339 format. The creation time is in `created_at` and the time of the most recent update is in `updated_at`. A configuration finds both on the entries of `items` in the `anthropic_rbac_roles` data source.

```hcl
data "anthropic_rbac_roles" "roles" {}

output "last_updated" {
  value = { for r in data.anthropic_rbac_roles.roles.items : r.id => r.updated_at }
}
```